`$.process.run` lets a Claude Code mod, a plugin that runs code inside Claude Code, start a program. The started program reaches the network with the user's own access. It falls outside the network controls that concern mods' `$.http.fetch` requests or the WebFetch tool: the organization's WebFetch policy, `CLAUDE_CODE_DISABLE_WEB_FETCH`, `WebFetch` deny rules, a policy mod's hook on `http.fetch`, and `CLAUDE_CODE_DISABLE_NONESSENTIAL_TRAFFIC` all leave it uncovered.